Citing a score correctly means knowing who produced it, which is not always the benchmark's author. For cost and accuracy figures on tests such as GDPval, SWE-bench Pro and WideSearch, the measuring party in Anthropic's Claude Platform guidance is Anthropic itself, running the benchmarks internally, except where a particular reference says otherwise. This rule holds for the guide titled "Optimizing for cost and intelligence."